A freelance web developer is racing a deadline and watching her usage closely. A friend recommends an add-on that makes Claude teach while it codes, and she wonders whether installing it has any downside this week.

The add-on is Anthropic's learning-output-style plugin, titled the Learning Style Plugin, and its README names two costs in a warning: "Do not install this plugin unless you are fine with incurring the token cost of this plugin's additional instructions and the interactive nature of learning mode."

The token cost arises because the plugin injects additional instructions into every session through a SessionStart hook. The interactive nature means that Claude is instructed to ask the user to write 5-10 lines of meaningful code at decision points instead of implementing everything automatically. If either condition does not suit her, the README's advice is not to install it.